**Field reference: issuer and rule values for Claude WIF on Kubernetes**

Workload Identity Federation (WIF) admits a Kubernetes pod to the Claude API through a federation issuer, which registers the cluster, and a federation rule, which maps tokens to an Anthropic service account. The values below are identical whether they go to the Admin API or into the Claude Console wizard. The wizard starts from **Connect workload** on the Workload identity page (`platform.claude.com/keys/workload-identity`), and its **Kubernetes** tile creates the issuer, the service account and the rule.

*Federation issuer for an on-premise cluster*

| Field | Example |
|---|---|
| `name` | `"onprem-k8s"` |
| `issuer_url` | `"https://kubernetes.default.svc.cluster.local"` |
| `jwks` | `{"type": "inline", "keys": [{"kty": "RSA", "kid": "...", "n": "...", "e": "AQAB"}]}` |

With `inline` keys, `issuer_url` serves only for comparison against the JWT's `iss` claim; Anthropic makes no attempt to reach it. Inline keys need a manual update when the cluster rotates its signing key.

*Federation rule*

```json
{
  "name": "onprem-inference",
  "issuer_id": "fdis_...",
  "match": {
    "subject_prefix": "system:serviceaccount:inference:inference-worker",
    "audience": "https://api.anthropic.com"
  },
  "target": {
    "type": "service_account",
    "service_account_id": "svac_..."
  },
  "workspace_id": "wrkspc_...",
  "oauth_scope": "workspace:developer",
  "token_lifetime_seconds": 3600
}
```

- `issuer_id` refers to the federation issuer by its `fdis_...` ID.
- `match.subject_prefix` is checked against `sub`, which Kubernetes writes as `system:serviceaccount:<namespace>:<service-account>`. Here it selects `inference-worker` in namespace `inference`. A trailing `*`, as in `system:serviceaccount:inference:*`, turns the value into a prefix match; use it only if all service accounts in the namespace should share one Anthropic service account.
- `match.audience` repeats the audience set on the projected token, which arrives in `aud`.
- `target` names the Anthropic service account by its `svac_...` ID.
- The remaining fields give the workspace as a `wrkspc_...` ID, the scope `workspace:developer` and a token lifetime of 3600 seconds.